Take a script, the short tool-calling code an agent writes in a Claude Managed Agents session with async tools (beta, select models), that made two calls and ran to completion. One call has its result and the other does not. The call without a result is still open, and so the script is open too. It stops being open once that last result comes in, or if the server ends it first. The same word, "open", covers calls and scripts.